**The `change` trigger on `claude_code.managed_settings_resolved`**

A `claude_code.managed_settings_resolved` event whose `managed_settings.trigger` is `"change"` tells an OpenTelemetry backend that the managed settings or the policy helper's state changed during a Claude Code session. Claude Code (v2.1.274 or later) sends it only when an attribute differs from the last event it sent. A changed setting value counts as such a difference even when `OTEL_LOG_MANAGED_SETTINGS`, the opt-in variable that adds the redacted settings and their digest to the event, is off.